An empty string is not the same as an absent variable when the Anthropic SDK resolves credentials. A line such as `export ANTHROPIC_API_KEY=""` can leave the variable holding its position in the precedence chain, so unused credential variables should be removed rather than emptied. This matters during a move from API keys to Workload Identity Federation, which two variables override completely. Those two, which have to be unset for the migration, are `ANTHROPIC_API_KEY` and `ANTHROPIC_AUTH_TOKEN`.